# Chat, skill and agent

The Claude Academy course AI Fluency for Scientists (beta) separates directing an AI from delegating to it. A chat depends on you: every step is yours to direct, which means the AI saves you time only during the period when you are there. To work agentically is to hand over a complete workflow and to know whether you can trust what comes back.

An agent, in the course's definition, is an AI that works toward a goal on its own. Its behavior is a loop. The agent takes a step, checks what that step returned, decides on the next move, and repeats the cycle until the job is done.

A skill sits between the chat and the agent. In the course's exercise, the skill is work you have already done with Claude, saved so that you can trigger it again at any time. That gives one route to building an agent, in three stages:

1. Do the work with Claude a single time.
2. Save it as a skill.
3. Give the skill a schedule.

The course's example is a weekly report on what is new in your field, set to run each Monday at 9 a.m.

A skill and an agent can share an objective and still differ in their parts. To see the gap before you make the conversion, ask Claude in the chat where you created the skill for a visualization that compares the anatomy of the skill with the anatomy of an agent pursuing the same objective. Study it for the additional pieces that appear in the agent and are missing from the skill, since those are what turn one into the other.